Slow answers annoy customers at a café's ordering kiosk, so the developer testing its Claude-powered assistant subtracts a point from the quality grade whenever a reply drags. When the average falls after a prompt change, nobody can say whether the assistant got orders wrong or just took longer.

Latency, cost and output tokens are side-channel metrics: measurements of how a call ran, as opposed to how good its answer was. Whatever method grades quality, an eval for a Claude app should record the chosen side-channel metrics on every case. They stay in separate columns alongside the quality score and are not folded into it.

The developer removes the penalty and writes each case with its quality grade, then seconds per turn, cost per call and output tokens in columns of their own. The next drop can be traced to the column that moved.